**Q: Which event fires when someone's seat changes?**

Look for `claude_user_seat_tier_updated` in the Compliance API activity feed (`GET /v1/compliance/activities`). It is recorded when an organization member's seat tier is changed. Two string fields identify the affected member: `user_id`, the tagged ID of the member whose tier changed, and `user_email`, their email address at the time of the change. The email therefore reflects that moment, which may not be the address the member has now. The same record carries `previous_seat_tier` and `current_seat_tier` for the tier before and after.

```
GET /v1/compliance/activities?activity_types[]=claude_user_seat_tier_updated
```